**Q: I'm new to structured outputs. I use `parse()` with auto-resume, and sometimes `parsed_output` is `null`. Is my schema broken?**

Not necessarily, because an unfinished answer gives the same result. In the Anthropic TypeScript SDK, `betaAutoResumeMiddleware` resumes turns that stop early, but only up to limits such as `maxResumes`. If the answer is still cut off when resuming stops, `parse()` gives a `parsed_output` of `null`. A stream's `finalMessage()` behaves the same way.

There is one exception: `parsed_output` isn't forced to `null` when a complete text block came before the cut-off one. Check the field for `null` before using it, for example with optional chaining as in `message.parsed_output?.primes`.